**What a custom component receives in the email agent**

When the email agent in anthropics/claude-agent-sdk-demos renders a custom React component, its specified design passes in the whole UI state (the persistent data the component is bound to) rather than a slice of it. That object comes through the `state` prop, and the second prop is `onAction`. For typed access in TypeScript, the author imports the state type, for instance `FinancialDashboardState` from `../ui-states/financial-dashboard`, and supplies it as the type argument of `ComponentProps`:

```typescript
React.FC<ComponentProps<FinancialDashboardState>>
```